The Guru MCP Server is described in Guru's Claude marketplace listing as having two built-in features: verification and lineage. Guru credits these features with making it easy for Claude "to deliver answers you can trust across every workflow." This is the listing's own statement about the server, which connects Claude to a company's knowledge layer.